**I assume the Dice integration for Claude comes with separate tools for searching, saving and applying to jobs. Is that right?**

No. The Dice listing in the Claude Marketplace shows exactly one tool, named `search_jobs`. No other tool appears under its Tools heading, so there is no listed tool for saving jobs or for submitting applications. The single tool matches what the listing describes: conversational AI search over Dice's database of active tech jobs from within Claude. You ask for roles in natural language, refine the criteria through chat and then navigate to the opportunities that you find.